The process at a regional newspaper is manual: reporters run attachments through the IT desk's checking tool, then upload them to claude.ai if it shows green. On deadline, people skip the first step. The developer who maintains the tool wants the check to happen during the upload itself.

File checks for Inference hooks address this. Announced on December 4, 2026, as a beta for Claude Enterprise organizations, they let the organization's AI security server allow or deny files that members upload on claude.ai. The decision comes before the file is stored, so it does not depend on a reporter remembering a step.

The limit matters for the rollout plan: file checks cover some uploaded files, not all of them. The developer can move the checking logic to the newspaper's AI security server, but should not tell staff that every upload passes through it.